**How do I point the MCP Apps basic-host at my own server? I tried passing a bare URL string.**

The basic-host, the test host in the `modelcontextprotocol/ext-apps` repository, takes its target from the `SERVERS` environment variable, and the value is a JSON array of URLs. Even a single server goes in brackets with double quotes around it. Set the variable inline when you start the host from `ext-apps/examples/basic-host/`.

macOS or Linux:

```bash
SERVERS='["http://localhost:3001/mcp"]' npm start
```

Windows PowerShell:

```powershell
$env:SERVERS='["http://localhost:3001/mcp"]'; npm start
```

Here `http://localhost:3001/mcp` is the default address of a locally running MCP App server, including the `/mcp` path. Once the host starts, go to `http://localhost:8080` to select and call your tool.